**"Export 7 is still running. Export 7 done." sends mixed signals**

A block that reads this way is accepted by the Claude Messages API, yet Claude may respond by calling the wait tool and never mention that the export finished. It comes from gluing the outcome onto the call's first `status: "running"` answer after Claude's reply was omitted from `messages`. By contrast, "So far 3 tables exported. All 9 done." is harmless when the first half came from a progress update, a later result whose `status` the API reports to Claude. Async tools therefore replace a first running result outright.